Marcus manages customer support, and he likes the idea of an agent drafting incident summaries. What makes him uneasy is the agent posting straight into a busy Slack channel, where a wrong diagnosis would spread quickly. So far he has kept posting manual.

A permissions policy in Claude Managed Agents handles this case by making sensitive actions wait for a human. The agent investigates and writes its summary as usual. Before the summary goes to Slack, the permissions policy fires. Marcus sees the draft on screen and approves it, and then the message goes out. His developers can therefore let the agent do the posting itself, while the step he considers sensitive stays on hold until a person has read the text.